**Q: Okay, I got my first synthetic test case from the Claude Cookbook recipe and it's decent, but it doesn't quite look like my real data. What now?**

A: The Python recipe "Generate synthetic test data for your prompt template" offers two next steps. You can generate more test cases, or you can edit the planning text, which is the plan Claude wrote in `<planning>` tags and the recipe saved as `planning_text`.

Editing the plan suits your situation because it steers the results. For the recipe's Acme Corporation support bot template, suggested edits include using numbered lines in the documents, making the documents longer and more detailed, and making the customer query more or less formal. Passing the edited text to the `get_test_data` helper tells Claude to follow that plan instead of writing a new one.